# Briefing: The Chief of Staff Agent Recipe

**What it is.** "The Chief of Staff Agent" is recipe 01 in the Claude Agent SDK cookbook, part of Anthropic's claude-cookbooks repository. The notebook builds a comprehensive AI Chief of Staff for the CEO of a startup, and its companion code lives in `chief_of_staff_agent/`.

**Purpose.** The scenario showcases advanced features of the Claude Agent SDK for production environments. It demonstrates how to create agent architectures with governance, compliance and specialized expertise.

**Features explored.** The recipe works through seven of them:

- CLAUDE.md files provide memory and context in the form of persistent instructions.
- Output styles tailor communication to different audiences.
- Plan mode does strategic planning for complex tasks without executing anything.
- Custom slash commands act as user-friendly shortcuts for common operations.
- Hooks automate compliance tracking and audit trails.
- Subagent orchestration coordinates specialized agents that bring domain expertise.
- The Bash tool runs Python scripts for procedural knowledge and complex computations.

**Where it sits.** Recipe 01 belongs to the cookbook's foundations sequence, in which every recipe builds on its predecessor. Two of the sequence's stated topics appear directly in the list above: multi-agent orchestration with specialized subagents, and hooks used for compliance tracking and audit trails. The sequence as a whole also covers the Python SDK's `query()`, `ClaudeSDKClient` and `ClaudeAgentOptions`, tool usage that ranges from basic WebSearch to complex MCP server integration, and connecting to external systems by way of the Model Context Protocol (MCP).